**Design review: prompt exposure with a customer-held EFS bucket on Claude Platform**

*Proposal under review.* A platform runs on Claude Platform with Enterprise Frontier Safeguards (EFS), and one customer will hold their own bucket and send requests. The design places an internal secret in the system prompt and appends platform instructions to each user message. The author argues that this is safe because the customer cannot read the system prompt in the bucket.

*What the author has right.* On Claude Platform, Transcripts, the readable copies of prompts and responses, exclude the system prompt. They also exclude tool definitions, MCP server definitions and output schemas.

*First finding: the appended instructions can be read.* Transcripts include user messages together with whatever the platform added to them. Claude's responses and tool calls with their results are included as well. The appended instructions will be visible in any Transcript that the customer's bucket receives.

*Second finding: omission from Transcripts does not protect the secret.* Because this customer holds the bucket and also sends requests, they might infer text the platform adds to those requests. The system prompt, tool definitions and tool results all fall under that risk, and it exists without any Safety Case.

*Requested changes.* Remove the secret from the system prompt, and check tool definitions and tool results for others. If the prompts themselves must be kept from this customer, change the design so that the platform holds the bucket.